A round headline in `/claude-api hillclimb`, the eval loop for Claude-powered apps, is one line of chat in this form: "v3 test 0.71 -> 0.74, change: <one line>". The score in it is reported only after every case has landed. A partial read is unreliable, since the sign it shows can flip by the time the batch finishes. If a figure has to be given mid-run anyway, it is flagged as `N/total`.